Lead Follow-Up for GoHighLevel, a MakeBox plugin in the Claude marketplace, includes six skills: `check-follow-up-results`, `find-waiting-leads`, `more-gohighlevel-tools`, `revive-quiet-leads`, `set-follow-up-reminders` and `write-follow-ups`. Five of them deal with following up on leads, while `more-gohighlevel-tools` reads or changes other parts of GoHighLevel.